Lovable, a platform that non-developers use to ship production software, was described as having large usage when its Cofounder and CTO, Fabian Hedin, spoke at Code with Claude. The description of his session, "How Lovable vibecodes production software at scale", stated that software built on Lovable was then serving 600M+ monthly sessions, meaning more than 600 million each month. The figure counts sessions across software built on Lovable.